**`at capacity` in the tunnel client's log**

`at capacity` is a log line that should be absent from a healthy Docker Compose install of a Claude Enterprise MCP tunnel. One `grep` over the `tunnel-client` log searches for it together with `relay authenticated`, the message that Anthropic accepted the connect token. The expected result has `relay authenticated` lines and no `at capacity` line.

```bash
docker compose logs tunnel-client | grep -E "relay authenticated|at capacity"
```